The macOS Architecture Concept page of the partner-built Zoom plugin for Claude lists three design rules for Zoom Video SDK macOS apps, and the second is "Separate render state from transport/session state." In the page's flowchart, render state is a node of its own, labeled View/Window Render State and driven by the Session Coordinator, the component that also calls the SDK. The plugin lives in Anthropic's knowledge-work-plugins GitHub repository.